**I looked for a "pin" flag under `mcp_servers` and found none. Where does it go?**

The pin lives in the request's `tools` array, on the `mcp_toolset` entry that configures that server. Give the toolset its own `tools` field and fill it with entries copied from the server's `mcp_tool_listing` response block:

```json
{
  "type": "mcp_toolset",
  "mcp_server_name": "example-mcp",
  "tools": [
    {
      "name": "echo",
      "description": "Returns the text it receives.",
      "input_schema": {
        "type": "object",
        "properties": { "text": { "type": "string" } },
        "required": ["text"]
      }
    }
  ]
}
```

Write `name` just as the server lists it, with no server name attached. This beta capability of Claude's MCP connector needs the `mcp-client-2026-09-15` or `mcp-client-2026-11-21` header on the Messages API, only one, accepted by your platform.